`anthropic-managed-agents-session-id`, `anthropic-managed-agents-agent-id` and `anthropic-managed-agents-environment-id` are request headers sent by a self-hosted Claude Managed Agents server. The first holds the ID of the session that the model call serves, the second the ID of that session's agent, and the third the ID of that session's environment. Your server generates the IDs. Each model call carries up to three of these headers when the Claude API is the inference provider, and none under any other provider.